**curl example for updating a vault on the Claude API**

*Can someone show a working curl call that renames a Managed Agents vault and tags it as production?*

Set `VAULT_ID` to the vault's identifier and `ANTHROPIC_API_KEY` to your key, then call the Update a Vault endpoint of the Managed Agents beta:

```bash
curl https://api.anthropic.com/v1/vaults/$VAULT_ID \
    -H 'Content-Type: application/json' \
    -H 'anthropic-version: 2026-10-21' \
    -H 'anthropic-beta: managed-agents-2026-04-01' \
    -H "Authorization: Bearer $ANTHROPIC_API_KEY" \
    -d '{
          "display_name": "Example vault",
          "metadata": {
            "environment": "production"
          }
        }'
```

This POST request renames the vault to "Example vault" and upserts the metadata key `environment` with the value `production`, while other metadata keys are preserved. The API key travels as a bearer token in the `Authorization` header.